**Working with a single federation issuer by ID**

Given an issuer's ID, the Claude API offers three ways to act on it. Reading it is a `GET` to `/v1/organizations/federation_issuers/{federation_issuer_id}` (Get Federation Issuer). Changing it is a `POST` to that identical path (Update Federation Issuer). Archiving it is also a `POST`, sent to the path below (Archive Federation Issuer):

```
POST /v1/organizations/federation_issuers/{federation_issuer_id}/archive
```

An Admin API key does not work for these requests; they take an `org:admin`-scoped OAuth access token from `ant auth login --scope org:admin` or a workload identity federation rule.